The in-app web flow in the Zoom plugin's Team Chat OAuth setup example, recommended for browser demos, begins when the user clicks **Connect Zoom User** in the app's UI. The backend responds with the authorize URL, `https://zoom.us/oauth/authorize`, together with a generated `state` value. The browser is then redirected to the Zoom consent screen. Afterwards the app's callback route validates `state` and exchanges the authorization `code` at `https://zoom.us/oauth/token`. The plugin lives in the anthropics/knowledge-work-plugins GitHub repository.